Tomasz runs IT for a logistics firm and keeps an Admin API key for his Anthropic organization scripts. When he adds a step that edits the settings of a trusted login provider, the key doesn't get him through.

The step calls the Claude API's Update Federation Issuer endpoint, `POST /v1/organizations/federation_issuers/{federation_issuer_id}`, which edits the record of an external OIDC identity provider. This endpoint does not accept Admin API keys. It requires an OAuth access token with the `org:admin` scope, and that token can come from two places: the login command below or a workload identity federation rule.

```bash
ant auth login --scope org:admin
```

Tomasz sends the resulting token in the `Authorization: Bearer` header in place of his Admin API key.